**Anthropic-managed git on Claude Code self-hosted runners**

A self-hosted environment runs Claude Code cloud sessions on runners that an organization deploys inside its own network. The feature is in public beta on Team and Enterprise plans. A session's repositories have to be cloned, fetched and pushed, and the runner can authenticate those operations in two ways.

In the first arrangement, the runner reaches the git host with credentials of its own. Such a runner has no need for the Anthropic git proxy, and its git works with any git host.

The second arrangement is the Anthropic git proxy, also known as Anthropic-managed git. The runner asks Anthropic to serve git for its sessions, so the runner image carries no SSH keys, credential helper, `.netrc`, or other git credentials for the session itself. When Anthropic serves a user's session, the runner's clone and the session's own fetches and pushes travel through Anthropic, which uses the GitHub OAuth token stored for the person who created the session.

Opting in is a request rather than a guarantee. A runner started with the proxy prints this line at startup:

```
Registering as opted in to Anthropic-managed git (--use-anthropic-git-proxy)
```

Anthropic then decides session by session whether to serve git. Each served session produces a `[runner:session]` log line containing `governed git ACTIVE`, while a session that Anthropic does not serve fails to start.

A served session is also limited in what it can push. Only branch pushes succeed: deleting a branch fails, and pushing any other kind of ref, such as a tag, fails too. Turning the proxy on also makes the runner delete and replace the global git config of the user it runs as, so the runner belongs in a container or under a dedicated user.